`/tasks` is the Claude Code command for keeping track of ultrareviews, the research preview cloud code reviews launched with `/code-review ultra`. It lists reviews that are running and reviews that have completed, opens the detail view for a chosen review, and can stop one that is in progress. Stopping has a cost: Claude Code archives the review's cloud session and returns no partial findings.